Kubernetes or a Linux host? The answer picks the deployment tool for a team that wants claude.ai members on Claude Enterprise to use a private Model Context Protocol (MCP) server through an MCP tunnel. Either way the team deploys the tunnel stack and then tests a tool call. Teams running on Kubernetes follow the Helm setup, while those with a Linux host follow the Docker Compose setup.